An operations lead at a small plant has no automated exports, only a spreadsheet she saved by hand, yet she hopes to get the numbers every morning. In the Claude for Manufacturing plugin, the `onboarding` skill accepts a file dragged into the conversation as a valid first-run source, whether it arrives in Step 2 or Step 3. Claude is told to confirm its identity one file at a time like any other and to record its cadence as "manual, not scheduled". The skill also has Claude say plainly what that means for her: scheduled skills such as `morning-plant-pulse` need a scheduled export or a live connector. The path from manual to scheduled is the export request specification, which sets out the fields, format, landing path and cadence of the export to be requested.